Reusing an unchanged JSON output schema does not guarantee that compilation is skipped on Claude Opus 5.6 or Claude Sonnet 5.6. A service sending one schema all day can see it compiled more than once, and frequent compiling can lead to a 429 or a 529 from the Claude API. This holds despite the mechanism that usually serves later requests with a known schema, the 24-hour cache of structured outputs.